**Reading the fine print on Claude cost results**

Published cost findings for Claude models each come with a boundary, and a developer who remembers the headline but forgets the boundary will misapply it. In what follows, effort means the Claude API setting (levels such as `low`, `medium`, `high`) that exchanges cost for intelligence.

Take upgrades. Moving from a model a generation or two old to the current one in the same tier can be the cheapest change available, often with effort lowered on the new model. Yet Claude Fable 5.2 at default effort came out more expensive per solved task than Claude Fable 5.1 on a coding benchmark, and on one research benchmark its lower cost per task arrived with a lower score.

Token prices mislead in a similar way. A model priced at twice the tier beneath it seems easy to rule out, but on one coding subset it matched that cheaper model's default-effort result while running at `low`, costing about 7% more per solved task. Candidates are therefore ranked by cost per completed task on the application's own traffic.

The orchestrator, in which a frontier model plans and cheaper workers do the bulk, roughly halved average cost on routine search work and saved more at the expensive tail. On the harder full set, that outcome reversed.

The advisor, in which a cheaper executor consults a frontier model on hard decisions, sounds like added capability. On Anthropic's coding benchmark the flagship pairing landed about on the executor's own effort curve, meaning extra effort bought roughly the same thing. Sweeping effort and pricing the stronger model alone come first. Good gating also requires a cheap signal of difficulty, since an executor asked to spot hard cases needs the judgment it is missing.